Every morning, appraisers at an auction house have saved prompts run automatically in their browsers. A developer collecting those results assumes that anything scheduled lives in the cloud and searches the wrong list.

The prompts are scheduled shortcuts in Claude in Chrome, a browser extension for talking to Claude in a side panel. The panel has more than one version, and the one that runs conversations on the user's machine is called the classic side panel. Conversations from the classic side panel and from scheduled shortcuts are local sessions. For Claude Enterprise organizations, the Compliance API returns them from the local session endpoints (`/v1/compliance/apps/sessions/local`) with `product_surface` set to `claude_in_chrome`.

If the expected sessions are absent there too, two settings are worth checking. These local sessions are not captured while HIPAA readiness is enabled for the organization, or while zero data retention (ZDR) is in effect for those sessions.